claude.ai/move-claude-science is the recommended place to recover chats from the standalone Claude Science app, whose access ended on December 16, 2026 (January 8, 2027 for Enterprise). Adding the chats to Claude there makes them readable again without the old app. A fallback exists for people who can't add them: if they're allowed to use Claude Code with those chats, Claude Code can read the chats and save them on their computer, together with copies of their files.